`clear_at: "next_user_message"` is the field that makes a system entry turn-scoped in the Claude API. The entry has `role: "system"` and sits inside the `messages` array:

```python
{"role": "system", "content": BATCH_NUDGE, "clear_at": "next_user_message"}
```

In this Python example, `BATCH_NUDGE` is a string that holds the reminder text. The API clears such an entry once a later user message exists. Turn-scoped system messages are in beta, so the request needs the beta header `mid-conversation-system-clear-at-2026-08-21`.